The zero data retention guarantee of Anthropic's Enterprise Frontier Safeguards (EFS) rests on the customer bringing its own storage for inputs and outputs. Neither Anthropic nor the customer's cloud provider keeps a copy of that data. Inputs and outputs are deleted promptly after they are written to the customer's storage. The customer configures its own access policies and audit logging, and it encrypts safety data with its own keys.